# How to give a script tenant-wide usage data in Claude for Government

Release 2026.12.16.1 of Claude for Government added tenant usage keys, a beta feature. A tenant usage key is a credential that lets a script read usage and estimated cost across the organizations in a tenant through the Analytics API.

1. **Turn on the setting.** The keys depend on the **Tenant usage keys** setting that arrived with them. Its default is off, so an administrator has to enable it first.
2. **Find the keys page in the tenant portal.** Where tenant usage keys are available, the page formerly called **Compliance API keys** was renamed **Admin API keys**. Internal instructions that use the older name refer to the same page.
3. **Choose what the key can read.** As of that release, the administrator picks this for each new key created on the page.
4. **Decide on the shape of the result.** The Analytics API returns the tenant's figures as one total or broken out by organization. The cost is an estimate.

**Comparing with the portal.** To look at usage by hand alongside the script's output, open the tenant portal's **Analytics** page, which also changed in 2026.12.16.1. It shows one table at a time, selected under **Group by**, and it gained usage and estimated spend by member and by day for ranges of up to 31 days. After changing which organizations are selected, click **Apply**, because the selection takes effect only then. The selector no longer picks all of a billing account's organizations in one step, so confirm that the organizations on screen are the ones you meant to compare.